**I administer Claude Code for about 200 engineers. Asking each one to toggle auto-update on our internal plugin marketplace won't work. Can I enable it centrally?**

Yes, through managed settings. Find your marketplace's entry under `extraKnownMarketplaces` and add this to it:

```json
"autoUpdate": true
```

That turns on background auto-update, Claude Code's unattended refresh of marketplaces and installed plugins after a session starts, for everyone who receives those managed settings. Those engineers don't need to visit **Marketplaces** in `/plugin` to enable it. The setting belongs on the `extraKnownMarketplaces` entry, not in the marketplace's `marketplace.json`, which has no such field. If the repository is private, the background check still relies on each engineer's git credentials and never prompts.